A release manager built a `/deploy` skill for Claude Code and is uneasy that Claude could start it after deciding a task calls for it. She wants to be the only one who triggers deployments. A second skill, full of background on an old subsystem, is the reverse case: people have no reason to run it.

A skill is a folder with a `SKILL.md` file, and by default both the user and Claude can invoke it. Frontmatter changes that. To stop Claude from invoking `/deploy` on its own, she adds:

```yaml
disable-model-invocation: true
```

For the background skill, this setting means only Claude can invoke it:

```yaml
user-invocable: false
```

With those two lines, `/deploy` waits for a person to call it, and the subsystem skill is left for Claude to use when a task matches it.